Reviewing a pull request, a security engineer asks whether a finished session labeled with a chat channel and thread can be assumed to come from the team's own bot. The author points out that the code also checks the agent's ID.

According to Anthropic's Slack × Claude Managed Agents quickstart (`managed-agents/slack` in claude-quickstarts), that isn't enough. Session `metadata` says where to reply but does not prove the session is the bridge's. Anyone with credentials for the same Anthropic workspace can start a session, on the same agent, with `slack_channel` and `slack_thread_ts` values of their choosing. A handler that trusted those keys would post that person's text into the Slack channel with the bot token.

Checking `session.agent.id` and `session.environment_id` is a useful first filter and nothing more, because agent IDs are not secrets. The idle webhook trusts only routes that the bridge signed.